**Our admin set a default effort level in Claude, but my conversations start lower than my teammate's. Why, and can I change it myself?**

You can change the effort level for any conversation, within limits. In a Claude Enterprise organization, two caps can restrict the level you select: the organization's effort cap for that model, and any cap set by your custom role.

A cap could explain the difference. When the default effort level is higher than a cap that applies to you, your conversations start at the highest level you're allowed instead of at the default. If your custom role caps effort below the default and your teammate has no such cap, you'd start lower than they do.